**The last response left no token, but an older one is saved**

Say a Claude turn took three requests, and the third response came back unfinished without a usable resumption token. If the token sent on the second request hasn't expired, that request can be sent again exactly with its own token and its own blocks. Responses that followed the original send get discarded. Expect that server tools may run again, and plan for expiry, which closes this route. Resumable Messages, a beta feature of Claude Platform, calls this choice Retry.